Zapier's connector for Claude covers management as well as creation. From a Claude chat, users can list, check, pause, edit, or delete their automations. The connector also lets them see which apps are connected, sign in to new ones, and choose which actions are enabled. Tasks that come up repeatedly can be saved as a Zapier skill.